**Mathematical aside: the Poisson estimate of Claude prompt cache hit rate**

Prompt caching on the Claude API keeps an entry for a TTL (time to live), and each read refreshes the entry. A request hits when it follows the previous one by no more than the TTL. With logged timestamps this rule is applied literally: sort the times and count every gap <= TTL as a hit. That TTL walk needs no usage data.

Some teams know only a volume, such as requests per day. Treating arrivals as a Poisson process then gives an approximation:

hit rate ~ `1 - e^(-lambda·TTL)`

Here lambda is requests per second, so daily volume is divided by 86,400 and the TTL is expressed in seconds.

```python
import math

def poisson_hit_rate(requests_per_day, ttl_seconds):
    lam = requests_per_day / 86_400
    return 1 - math.exp(-lam * ttl_seconds)
```

Only the product lambda·TTL matters, and it equals the TTL divided by the average gap. That makes it easy to compare the formula with the shortcut of asking whether the average gap is under the TTL.

| lambda·TTL | Shortcut's verdict | Poisson estimate |
|---|---|---|
| 0.5 | cache expired | about 39% |
| 1 | borderline | about 63% |
| 2 | cache warm | about 86% |
| 3 | cache warm | about 95% |

The shortcut yields a yes or no and treats traffic as evenly spaced, ignoring burstiness. At 0.5 it writes off caching although roughly two in five requests would hit, and at 2 it hides a miss rate near 14%. Both the timestamp walk and the formula estimate better. The formula is the fallback for when aggregate volume is all that is known.